### Tracing a Claude apps gateway 403 to a rule or to the upstream

Administrators of a Claude apps gateway can check the audit log when a Claude Code user reports a 403. If one of the gateway's access control rules produced the 403, the log holds a record of it along with the reason. An upstream can also deny authorization, and in that case the denial passes through the gateway. Either origin reaches the Claude Code user as the same error, `Gateway refused the request`, which tells them to check with their gateway administrator.